**Changing model or effort partway through a voice conversation with Claude**

A spoken conversation in Claude's voice mode need not stay on the model it began with. The user can move to another model that their plan includes (Claude Fable is currently excluded from voice mode), choosing the model alone and not a particular generation of it. The effort level chosen in text chat does not necessarily apply, since voice mode can use another one, and adjusting it is possible only as long as effort is shown in the control. That control, reached by a tap or click while in voice mode, is the model selector.